`/compare-files` is an example Claude Code slash command from the command-development skill of the plugin-dev plugin. It accepts two files, named by `argument-hint: [file1] [file2]`, and tells Claude to present a structured comparison report. The report has four parts: differences (lines added, removed and modified), functional changes (breaking changes, new features, bug fixes, refactoring), impact (affected components, required updates elsewhere, migration requirements) and recommendations (code review focus areas, testing requirements, documentation updates needed).

```
> /compare-files src/old-api.ts src/new-api.ts
```